**Lowering cost while keeping the same Claude model**

When costs on the Claude API are too high but quality is fine, switching models is not the only option. A workload can stay on its current model and give up some intelligence in return for lower latency and lower cost. The control for this is effort. In an Anthropic benchmark of 134 repository coding tasks on Claude Managed Agents, Claude Opus 5.5 cost $4.78 USD per attempt and passed 72.1% of attempts at `medium` effort, against $1.84 USD and 63.0% at `low`.